A florist with no programming background has let Claude walk her through building an order-tracking tool. She has plenty of time to review it, yet staring at the code tells her nothing about whether it is sound.

Her difficulty matches the top barrier in Anthropic's Education Report "How people check Claude's work." Of 129 Claude Academy participants, 62 named a barrier to discernment (the accuracy and relevance of AI's outputs), and lack of subject matter expertise topped the list. The researchers had expected time pressure to lead. It is hard to judge an answer without knowing what good looks like: some non-technical participants led through software-development solutions couldn't tell good code or architecture decisions from bad ones. One learner watched online gardening videos to gain just enough knowledge to evaluate Claude's recommendations, and the florist could likewise study enough to judge her tool.